`ListenerContext`, the object handed to event listeners in the email-agent demo of anthropics/claude-agent-sdk-demos, already carries methods for changing emails. The demo's UI State and Components Specification lists them as existing methods. `archiveEmail`, `starEmail`, `unstarEmail`, `markAsRead` and `markAsUnread` take only an `emailId` string, while `addLabel` and `removeLabel` also take a `label` string. Every one returns `Promise<void>`.

```typescript
archiveEmail: (emailId: string) => Promise<void>;
starEmail: (emailId: string) => Promise<void>;
unstarEmail: (emailId: string) => Promise<void>;
markAsRead: (emailId: string) => Promise<void>;
markAsUnread: (emailId: string) => Promise<void>;
addLabel: (emailId: string, label: string) => Promise<void>;
removeLabel: (emailId: string, label: string) => Promise<void>;
```